About 70 characters is the ceiling for a passing product title, and the title must also name the product plainly instead of showing only a SKU or stacking keywords. For descriptions, the bar is at least a few real sentences covering what the item is, what it fits, what comes with it and what sets it apart. These pass conditions come from the catalog refresh, the bulk product scoring and rewriting pass in the `seo-ai-visibility` skill of Anthropic's Small Business plugin.